**I assumed any Claude agent has to run in a process I keep alive myself. Is there an option where Anthropic hosts it?**

There is, and it is called Managed Agents. The Claude Agent SDK runs in a process you operate, but with Managed Agents Anthropic hosts the agent and you configure it through the Claude API. It is a hosted agent harness, meaning the agent loop is run for you. The sessions can live in one of two places: a cloud sandbox that Anthropic manages, or a self-hosted sandbox on your own infrastructure. You can work with Managed Agents in three ways: through the SDK for your programming language, through the `ant` CLI, or through the REST API.